# How-To: Opening a Run of the social-content-engine Skill

These steps follow the calendar instructions of the social-content-engine skill in Anthropic's Small Business plugin. They describe what the skill tells Claude to do before putting new posts in front of a business owner.

**1. Find the calendar's home.** Open `content-calendar.md` in the working folder and read the `Home:` line at the top, which records where the owner views the calendar: `artifact`, `notion: <page name or link>` or `trello: <board name>`. Update that destination and no other. A missing line means the default, the artifact.

**2. Report status before proposing anything.** Show what has been published since the last run, what is still scheduled, and when the undrafted gap begins, as in this example:

```
Published since last run:   6 posts (Jun 2 – Jun 24)
Still scheduled:            4 posts (through Jul 6)
Gap starting:               Jul 7 — nothing drafted
```

According to the skill, owners judge it on whether that gap is shrinking.

**3. Give each post its own row.** The columns are Date, Channel, Path, Theme, Asset type, Angle and Status. Path determines whether a row ever touches Canva, so fill it in carefully: mark every email row `Text-only` before presenting, and tag each repurposed row against the asset it comes from, so that no one regenerates a design that already exists.

**4. Flag conflicts before presenting.** Three kinds are named: two posts for the same product on the same day, a promotional post that falls on a holiday, and a sale post dated after the sale has ended.